A learner deciding what to review should go back over the 4D Framework, then consider its application to designing courses and writing learning objectives, and finally look at its role in using AI to develop learning materials and assessments. Together these subjects make up the scope of the final quiz in AI Fluency for educators on Claude Academy.